A marketing coordinator asks Claude in a Cowork session to draft copy for the spring campaign, hits send, and sees that she typed the wrong product name. Her usual fix is to copy the whole message, paste it again, and correct it in a second send. Her company runs Claude Desktop as a third-party (3P) deployment.

For 3P deployments, Claude Desktop v1.46388.1, released 2026-09-04, added an Edit button to your most recent message in Cowork and Chat sessions. She can use Edit on the message she just sent, revise the product name, and resend it. The button was added for the most recent message.

The same release fixed a related problem in Chat sessions, where "Restart conversation from here" had been doing nothing.